Two files sit in the project folder of a subtitling service: a text file of instructions for an agent and a scanned style sheet. Its developer wants both sent to the Claude API without pasting their contents anywhere.

The `ant` command-line tool expands file references for this. Prefix the path with `@`, wrap it in quotes, and place it in a document passed on stdin or in a structured flag value such as `--message`, where it might read `data: "@./scan.pdf"`. The stdin form, with the beta agents resource:

```bash
ant beta:agents create \
  --name "Researcher" --model '{id: claude-opus-5-6}' <<'YAML'
system: "@./prompts/researcher.txt"
YAML
```

The same mechanism carries a risk. A stdin document may name any file your account can read, and `ant` sends what that file contains in the request. Feed it a document only when its origin deserves the same trust as your own command line.